Yuki handles photography for a restaurant group. The spring menu shots need to go up, and last year's pictures are still cluttering the library in Agility CMS. She would like to ask for this in plain language.

The Agility CMS MCP server, listed in the Claude marketplace as a connector for AI assistants, includes three media tools: `initialize_media_upload`, `list_media` and `delete_media`. They line up with what the listing says the server can do with media: upload, browse and remove it. Yuki might ask to see what is in the library, begin uploading the new photos, and then name the old files to remove. Removal has a safeguard, since the server gates destructive actions and deletes require typing DELETE. All of it happens within the permissions of her Agility account.